The "Drive" option in a Claude project's Files section adds a Google Drive document to project knowledge, so that Claude can access it in chats within that project. Open the project, find Files, click "+", select "Drive," and then search recently accessed documents or paste the document's URL. This use of the Google Drive connector is available only in private projects. It is disabled for shared projects.